# Briefing: Conventions to Settle Before Building a Zoom Integration

**Background.** Anthropic's knowledge-work-plugins repository on GitHub hosts the Zoom Plugin, a partner-built Claude plugin for planning, building and debugging Zoom integrations. Inside its rest-api skill, the API Architecture reference sets out Zoom REST API base URLs, regional routing, identifiers, time formats and request conventions. Three of its conventions shape an integration early.

**Host.** The default is the global `https://api.zoom.us`. Regional alternatives exist for the United States (`https://api-us.zoom.us`), Canada (`https://api-ca.zoom.us`), the United Kingdom (`https://api-uk.zoom.us`), the European Union (`https://api-eu.zoom.us`), Saudi Arabia (`https://api-sa.zoom.us`), India (`https://api-in.zoom.us`), Singapore (`https://api-sg.zoom.us`) and Australia (`https://api-au.zoom.us`). Vanity accounts use `https://{vanity}.zoom.us`. In every case the base URL is the host followed by `/v2`.

**Naming users.** The keyword `me` can replace a `userId` or `accountId` in a path, but not for every app type. Server-to-Server OAuth apps do not support it and must not use it, so their paths carry an actual `userId` or email address, for example `GET /v2/users/{userId}` or `GET /v2/users/{email}/meetings`. Account-level OAuth apps may send either `me` or a `userId`, and for them `me` means the user who installed the app.

**Naming meetings.** Two identifiers have different lifetimes. The numeric Meeting ID is reusable across a recurring meeting and expires 30 days after last use. The UUID is generated for each occurrence, identifies that single instance and never expires.